The marketing-claims-review skill, in the product-legal plugin of Anthropic's claude-for-legal repository, has Claude fill in one block per claim: the exact quote, its type, the substantiation status, a call, a suggested fix and a one-line reason.

```markdown
**Claim:** "[exact quote]"
**Type:** [Specific factual | Comparative | Implied | Absolute]
**Substantiation on file:** [Yes — link | No | Unknown]
**Call:** [✅ Fine | ⚠️ Needs substantiation | ⚠️ Needs rewording | 🔴 Cut]
**Suggested fix:** "[alternative phrasing that keeps the energy]"
**Why:** [one line]
```

In the output, the blocks are grouped 🔴 first, then ⚠️, then ✅.